# How to add file checkpointing to a Python Claude Agent SDK app

File checkpointing lets you restore files that an agent changed with the Write, Edit, or NotebookEdit tools. The work has three parts: turn the feature on, record a checkpoint UUID from the response stream, and call `rewind_files()` with that UUID when you want the files back.

**1. Set the options.** `enable_file_checkpointing=True` switches tracking on. The `replay-user-messages` extra argument is required for user message UUIDs, which serve as checkpoints, to appear in the stream. The `acceptEdits` permission mode approves the agent's file edits without prompting.

```python
options = ClaudeAgentOptions(
    enable_file_checkpointing=True,
    permission_mode="acceptEdits",
    extra_args={"replay-user-messages": None},
)
```

**2. Record the identifiers.** Take the checkpoint from the first `UserMessage` that has a UUID and the session ID from the `ResultMessage`.

```python
checkpoint_id = None
session_id = None

async with ClaudeSDKClient(options) as client:
    await client.query("Refactor the authentication module")
    async for message in client.receive_response():
        if isinstance(message, UserMessage) and message.uuid and not checkpoint_id:
            checkpoint_id = message.uuid
        if isinstance(message, ResultMessage) and not session_id:
            session_id = message.session_id
```

**3. Rewind.** Open a second client that resumes the session with checkpointing enabled, send an empty query, and call the method inside the loop before breaking out.

```python
if checkpoint_id and session_id:
    async with ClaudeSDKClient(
        ClaudeAgentOptions(enable_file_checkpointing=True, resume=session_id)
    ) as client:
        await client.query("")
        async for message in client.receive_response():
            await client.rewind_files(checkpoint_id)
            break
```

Import `ClaudeSDKClient`, `ClaudeAgentOptions`, `UserMessage`, and `ResultMessage` from `claude_agent_sdk`, and run the three snippets inside one `async` function. Use a project that contains an authentication module, or change the prompt to name files that exist in yours.